**Practice questions: offering Enterprise Frontier Safeguards to customers (beta)**

**1. What does Enterprise Frontier Safeguards (EFS) give a company that serves Claude to customers?**
Its eligible customers can use supported Claude models with their safety data in a bucket that the company or the customer holds. This helps when a customer wants Claude's most capable models and its security team asks where safety data is stored and who reviews it.

**2. A company has no Anthropic account team and isn't approved to use EFS. What does it do?**
It applies for EFS first. Offering EFS to customers needs Anthropic's approval, and without an account team the contact for that is the Anthropic sales team.

**3. One team wants EFS for its own work. Another company accepted only the zero data retention (ZDR) terms. Does the setup for customers apply?**
It applies to neither. The first gets EFS for its internal organization. The second, not having accepted the EFS terms, follows the User profiles guide.

**4. A company has a Business Associate Agreement (BAA) with Anthropic and Legacy ZDR. Which organization does it use?**
It uses EFS in a new organization. It must not confirm, in the Verification Portal or through its account team, that the current organization is free of protected health information (PHI).

**5. Is `claude-opus-4-5-20251101` supported?**
Yes. The other supported models are `claude-opus-4-6`, `claude-opus-4-7`, `claude-opus-4-8`, `claude-opus-5`, `claude-opus-5-5`, `claude-opus-5-6`, `claude-sonnet-4-6`, `claude-sonnet-5`, `claude-sonnet-5-5`, `claude-sonnet-5-6`, `claude-haiku-4-5-20251001`, `claude-haiku-5-5`, `claude-fable-5`, `claude-fable-5-1` and `claude-fable-5-2`.